**Thinking controls, product by product**

Thinking, the Claude Platform feature in which Claude reasons about a problem ahead of its answer, is controlled in two different ways. In the Messages API, the caller configures it on the request through the `thinking` parameter:

```json
"thinking": {"type": "adaptive"}
```

Managed Agents takes that decision away from the developer. There, thinking is always on, Managed Agents itself picks the configuration, and an agent definition contains no `thinking` field to fill in.